**Q: My shop isn't in the United States. Is the tax-prep skill in Anthropic's small-business plugin any use to me?**

It is useful for closing your books, but it won't produce a tax figure. The skill's tax math is US federal only, so it tells Claude to read `Country` from the `## Business context` block before Step 1, the book-closing step. For a business outside the US, Claude is to say so in one line and still run Step 1 so that the books are closed. You are then handed the closed-books packet for your accountant in place of a US estimate or a 1099 list. The skill instructs Claude not to run the US calculation at all.